More than 750 state anti-trafficking policies were analyzed by a nonprofit whose government affairs team consists of one person. By the organization's account, that team converted the analysis into recommendations that local advocates can bring to legislators. It credited the help to Claude in a testimonial that Anthropic published on its Claude for Nonprofits page.